An email agent that keeps structured data over time and shows it through custom views needs a rule for which code changes the data and which code displays it. One such rule gives updates to actions and listeners and gives visualization to components, so data handling and presentation stay apart. That is the design laid out in the UI State and Components Specification, part of the email-agent demo in the anthropics/claude-agent-sdk-demos repository.